**`uploadType` in the Google Drive API v3**

`uploadType` selects how content reaches the upload host, `https://www.googleapis.com/upload/drive/v3/files`. The google-drive-api skill in Anthropic's claude-tag-plugins repository describes three modes:

- `media`: up to 5 MB, content only with no metadata, sent by `POST` or `PATCH` with the file's `Content-Type` and a raw body.
- `multipart`: up to 5 MB, metadata and content in one call as `multipart/related` (or `-F` form parts). Part 1 is JSON metadata and part 2 is the content.
- `resumable`: for files over 5 MB, or when network reliability matters.